A log line that stores only the error text will not show which `claude_file_...` ID failed against Anthropic's Compliance API. When such a file has been deleted, or exists in no organization readable by the key, the 404 `not_found_error` identifies it by its underlying UUID rather than by the ID sent in the request. File endpoints and generated-file endpoints behave the same way here. The body takes the form `File not found: 0d3b8f72-6c1e-4a59-b2de-7f4c9a1e5b60`.